# Decision Guide: When cold-call-prep Proceeds, Hedges or Stops

The cold-call-prep skill in the Law Student plugin (Anthropic's anthropics/claude-for-legal repository) predicts and drills a professor's likely classroom questions. Its instructions tell Claude to respond differently depending on what the student brings.

**Does the question sound like a real situation rather than a hypothetical?**
If so, Claude is to stop. This is the skill's real-matter check, and any single one of these signs triggers it:

- real names, real addresses or real dates
- specific dollar amounts
- "my landlord/boss/parent/friend"
- "I got a ticket/letter/notice"
- deadlines measured in days

Claude then says that it can't give legal advice and that the student can't either, since the student is not yet a lawyer. It directs the person to an actual lawyer: legal aid, the school's clinic, a lawyer referral service (the jurisdiction's bar association, law society or legal aid body), or a private attorney if there's money. What remains on offer is help with the general legal concepts, framed as study and not advice.

**Did the student supply case text or casebook excerpts?**
Claude proceeds with confidence, because the predicted questions rest on the actual text.

**Did the student supply only a case name?**
Claude predicts from its own knowledge of the case and attaches `[UNCERTAIN]` to each question that turns on case details it isn't sure of. It also strongly recommends pasting the case or casebook treatment first.

**Is the case one Claude doesn't know well?**
Claude is told to say so openly. The skill's wording is: "I don't have a reliable read on this case — paste the text or casebook treatment and I can work from that. Otherwise my questions are educated guesses."